Magnific, an AI creative platform, measured three improvements in its first evaluation round after switching its agent to Claude. The share of multi-step tasks completed fully end to end rose from 18% to 45%, which is 2.5x more. The average share of steps completed rose from 77% to 91%. The share of tasks where the user got what they wanted rose from 68% to 82%.